**A third-party API response that contains instructions**

Imagine a client tool that calls an outside API, and the returned text includes a line telling Claude to abandon its task. An attacker with influence over that API could have put it there; the same risk applies to scraped webpages, incoming email and files that users upload. This is indirect prompt injection. To reduce it in Claude API tool use, leave untrusted content in `tool_result` blocks instead of copying it into the `system` prompt or an ordinary user `text` block.